**Q: I want to stop Claude from publishing artifacts in Claude Code. I added `claude-artifacts` to `deniedMcpServers`, so that should do it, right?**

Not reliably. `claude-artifacts` is the MCP server Claude uses to publish artifacts, but denying it may leave publishing possible, because Claude might still use the built-in `Artifact` tool.

Omitting it from your allowlist doesn't settle things either. On Claude Code v2.1.337 or later, the `claude-artifacts` server can load without an `allowedMcpServers` entry.

The control that stops Claude from publishing artifacts is turning artifacts off for your organization, so use that instead of the MCP allowlist or denylist.